**Q: If I give a teammate view access to our shared Claude project, does that mean they can only look and can't talk to Claude? And what more does edit access allow?**

View access includes chatting. In a shared Claude project (sharing is available on the Claude for Work plans, Team and Enterprise), a member with "Can view" can view project contents, access the knowledge and chat, but cannot make changes. Think of it as read-only access with discussion rights. A member with "Can edit" has full collaboration power: they can modify instructions, update knowledge, manage members and actively contribute to the project. Because "Can edit" includes managing members, it grants more than the ability to change files.